Renaming a tool partway through a Claude Messages API conversation is a two-place edit: the definition in `tools` and each earlier call to that tool in `messages`. The need comes up when two entries in `tools` share a name, which the API doesn't allow. One example is a custom tool called `wait` beside the wait tool for async tools, whose name is fixed, so the custom tool has to change. A request with duplicate names returns the 400 error `Tool names must be unique`.